**Q: Something I keep wondering about: what if a developer's plugin has a hook that hangs or crashes? Does Claude Code's sec-default mod lose its grip on the tool list?**

A person's hook that crashes the worker or overruns its budget is skipped, and sec-default, Claude Code's security default for organizations, still answers `tool.list`, because it runs outside the worker.

Such a hook can delay that answer, though. A turn waits 10 seconds for a raise of the event and then goes on with the answer that stood. Before the first answer lands, the removals an organization makes through sec-default do not stand on that turn. A person's plugin can cause this delay at each raise.